**Q: In an MCP TypeScript SDK v2 server, should I build the `McpServer` once globally? And where does my shared API client go?**

Build the server inside a factory function and keep shared clients outside it. The quality checklist in the mcp-builder skill's Node/TypeScript SDK v2 guide (anthropics/skills) says `createServer()` should return a new `McpServer` on every call, with everything registered inside it, while shared clients live at module scope.

```typescript
import { McpServer } from "@modelcontextprotocol/server";
import { serveStdio } from "@modelcontextprotocol/server/stdio";

// Shared clients live here, at module scope

function createServer(): McpServer {
  const server = new McpServer({ name: "example-mcp-server", version: "1.0.0" });
  // Register everything here
  return server;
}

serveStdio(createServer);
```

The function itself is what gets passed to `serveStdio`, or to `createMcpHandler` for HTTP, where each request has its own server instance.